An organization that already tracks work by charge code or client-matter number can apply those same codes inside Claude. Three kinds of items can be tagged this way: projects, chats, and sessions. The codes come from the organization's existing scheme, with charge codes and client-matter numbers serving as Anthropic's examples. This capability is called Project tags, and it is offered to eligible Claude Enterprise organizations.